**Would a server cert naming just my tunnel domain be enough for the MCP tunnel proxy, or does it need more?**

It needs the wildcard. For MCP tunnels on Claude Platform (research preview), the server certificate's subject alternative name (SAN) must include `*.<tunnel-domain>`. Claude reaches your routes at hostnames such as `docs.<tunnel-domain>`. An OpenSSL extension line listing both forms looks like this:

```
subjectAltName = DNS:${TUNNEL_DOMAIN},DNS:*.${TUNNEL_DOMAIN}
```

The certificate serves inner TLS: the proxy listens on plain WebSocket, and TLS travels inside that stream. Under manual provisioning of Anthropic's Helm chart, you generate this certificate yourself, so getting the SAN right is your job.